Two or three concrete use cases come first when planning a skill for Claude. The builder also works out which tools are needed, whether built-in or MCP tools, plans how the folder will be laid out, and reads the guide and example skills. A quicker route is to let skill-creator draft the skill and check the result against the same list afterward. These preparation steps form the "Before you start" part of the quick checklist in Anthropic's Complete Guide to Building Skills for Claude.